**Skill metadata**

Skill metadata consists of an Agent Skill's name and description, and it is what the list call of the Skills API returns for each Skill in the Claude API. When Skills are used with a model that supports the code execution tool, such as `claude-opus-5-6`, Claude loads this metadata at startup to determine which Skills are available. The full instructions of each Skill stay unloaded at that point. This discovery stage is the first level of progressive disclosure, the scheme in which a Skill's content is loaded in stages.